Leave a location off a containment list and a reader takes it to mean "none there," when the truth may be "not checked." Those are different statements, just as `checked: false` means something different from `qty: 0`. To prevent the confusion, every one of the five containment locations appears on a nonconformance report (NCR), including any whose quantity is zero. The requirement is written into `ncr-writeup`, the skill that guides Claude through NCRs in Anthropic's Claude for Manufacturing plugin.